Priya is a contractor setting up Claude for Government for a county agency. She wants staff to sign in with the agency's existing work accounts, but she is the only tenant administrator, and her own email address is at her firm's domain rather than at the domain the agency verified.

What she needs is single sign-on, and it has a precondition. Since release 2026.11.19.1 of Claude for Government, connecting single sign-on for the first time requires at least one tenant administrator whose address is at a verified domain. Priya should first make someone with an address at the agency's verified domain a tenant administrator, and then connect single sign-on.

The same release added a lasting rule: once single sign-on is connected, the last tenant administrator with an address at a verified domain can't be removed.